**The `-D` flag and Anthropic Java SDK credentials**

The `-D` flag sets a Java system property, such as `anthropic.apiKey` or `anthropic.authToken`, on the command line. The Anthropic Java SDK reads those properties, but the flag is the wrong place for a Claude API credential: other users of the same computer might be able to read the command line. When you set a credential outside your code, use its environment variable instead, which is `ANTHROPIC_API_KEY` for an API key and `ANTHROPIC_AUTH_TOKEN` for an access token.